After two acquisitions, a staffing-software group reaches Claude through four different arrangements. One developer has been asked for a single timeline of organization events and wants to know what each collector logs in with.

The events come from the Activity Feed of the Compliance API, and the credential depends on the type of organization:

- **Claude Enterprise:** a Compliance Access Key, created in claude.ai.
- **Standalone Claude Console organization on the Claude API:** a Console Admin API key.
- **Claude Platform on AWS:** AWS credentials, with the `ListComplianceActivities` IAM action granted to the calling principal.
- **Claude Models on Google Cloud (Anthropic managed):** Google Cloud credentials.

The AWS and Google Cloud organizations create neither key type. Each organization also needs the Compliance API enabled, because enabling it is what starts activity recording.